A streaming community's chat bot stores its canned replies, many full of emoji, in a text file that Claude updates. After one edit the bot went silent: the file had zero bytes, and the log showed an encoding exception at the save step.

The edit came from `claude-sonnet-5-6` through Claude Platform's text editor tool (`str_replace_based_edit_tool`, type `text_editor_20250728` for Claude 4 and later models). The developer's Python code implements its `str_replace` command, including the write. An error during that write leaves the file empty, so invalid Unicode must not be allowed to raise one. Passing `errors="replace"` writes `?` in its place:

```python
new_content = content.replace(old_text, new_text)
# Write ? for invalid Unicode, since an error here would leave the file empty
with open(file_path, "w", encoding="utf-8", errors="replace") as f:
    f.write(new_content)
```

This code should run only after confirming that `old_text` matches exactly one location in `content`.